**What Claude can reach when nobody asked**

When Claude begins a task in a Slack channel by itself, with no request from a user behind it, no member's personal claude.ai tools are available to it. It relies on the access that belongs to the channel. In Claude Tag this applies to Routines and to all other work Claude initiates, so a user's personal connectors stay out of those tasks.